Every time the recipe assistant finishes an ordinary text reply, its backend tacks on an instruction ("The oven is now preheated") as a `role: "system"` message, and the Claude API answers with a 400. The developer, who runs Claude Fable 5.2, suspects preserved thinking, the check that ties each `thinking` block to the conversation before it, and starts hunting for an edited turn.

No edit is involved. This 400 is a placement error and has nothing to do with binding. A mid-conversation `role: "system"` message is accepted in two positions: after a user message, or after an assistant message that ends in a server-tool result. Anywhere else the request is rejected. The fix is to hold the instruction until a user message exists, such as the cook's next question or a message carrying `tool_result` blocks, and append the system message directly after it.